**I maintain an MCP server and can never decide between info and notice. How are the milder log levels meant to be used?**

Model Context Protocol (MCP) logging gives each of its four lower severity levels a meaning. Use `debug` for detailed debugging information, such as function entry and exit points. Choose `info` for general informational messages, for example progress updates on an operation. Reserve `notice` for events that are normal but significant, like a configuration change. Finally, `warning` covers warning conditions, such as use of a deprecated feature. So routine progress is `info`, while a changed setting is `notice`. MCP Logging itself is deprecated as of protocol version `2026-07-28`, and existing implementations SHOULD migrate to `stderr` (stdio transports) or OpenTelemetry.